# Worked example: a Datadog query becomes part of a Claude Tag skill

An engineering team has a Datadog skill in its Claude Tag skills repository, a GitHub repository that syncs automatically and that Claude has write access to. A skill is a set of instructions for using a tool or following a process, written in the format Claude Code also uses. This one explains which Datadog endpoints answer which questions, and it ships inside a plugin, a package of one or more skills.

During a thread, Claude finds a query pattern that answers an engineer's question. Claude Tag does not open skill pull requests on its own initiative, so the engineer asks for one in the channel:

```text
@Claude that worked. Open a PR to the skills repo so the Datadog skill includes that query pattern.
```

Claude opens a pull request against the skills repository. Its author is the Claude GitHub App identity, and it links back to the thread that prompted it. A teammate handles it like any other contributor's pull request, with the option to approve, edit or close it, and merges it after a small edit.

The merge pushes the change to the default branch, and the updated plugin syncs to the organization automatically. The next new thread in any covered channel uses the revised Datadog skill.

To collect fixes on a schedule, the team also sets a routine, a recurring instruction that sweeps the channel's corrections into proposed updates:

```text
@Claude every Friday, review what you got wrong in this channel this week and open one PR to the skills repo with the fixes.
```